A supplement brand's editor has a grainy bedroom selfie of a creator and wants a bottle added to her hand, same room. An earlier prompt beginning "Compose a vertical 9:16 UGC selfie frame..." returned something synthetic-looking.

The `quickdesign` skill, which guides Claude's use of the `quickdesign` media CLI, says that when an avatar (the supplied person's photo) is given and the setting doesn't change, Claude should edit rather than regenerate. Compose-style prompts make its image-edit model, `nano-banana-2`, render a fresh AI-look image that loses the original's lighting, grain and lo-fi authenticity.

The skill calls for edit-style verbs, where `@Image1` labels the photo:

```
Edit @Image1: add ...
Take @Image1 as-is and only change ...
Keep every pixel of @Image1 except [region]
```

Claude also avoids re-listing scene details that the reference shows, and strips "photo-realistic", "studio quality" and "8K", which trigger regeneration.